**Q: I'm new to Claude Code plugins. One of them relies on another plugin. What happens if that other one isn't available, and where would I see it?**

A Claude Code plugin can declare dependencies, and when one of them can't be satisfied, there are two possible results: the plugin fails to install, or it installs and stays disabled.

Most of the messages reach you at one of two moments. During install, the refusal comes back as the install's own error message. At load time, the problem shows up in the **Errors** tab of the `/plugin` panel, which you open by typing `/plugin` inside a session. A plugin that installed but remains disabled is therefore worth checking in that tab for an unmet dependency.